Message threads have clear limits as a latency tool on the Claude API. Their benefit comes from follow-up calls omitting messages already sent, so a task made of one call gains nothing, and neither does a wait measured on a task's first call. Code that rebuilds the conversation history also gets no speedup. When prompts are short, there is little to leave out, and a measurement will typically come back as "can't tell."